A denied claim needs a written explanation that points to specific policy language, and a claim where liability is reasonably clear calls for a fair settlement offer. An insurer must also acknowledge claims promptly, carry out a prompt and fair investigation, and confirm or refuse coverage within a reasonable time. These five duties are how the sample claims manual for the made-up insurer Acme Insurance, found in Anthropic's claude-cookbooks repository, sums up the core obligations of the NAIC Unfair Claims Settlement Practices Model Act as each state has adopted it.